Pasted non-breaking spaces and Windows line endings are the likely explanation when a `bash` call in self-hosted Claude Managed Agents is refused and nobody was prompted. Some invisible and control characters can conceal text inside a command, so the server rejects the call. Telling the agent to use escape sequences for those characters resolves it. This denial happens under the permission policy named `always_ask`.